**Q: Is it a bug that Claude Opus 4.6 opens several lines of research I never asked for?**

No. Claude Opus 4.6 does more upfront exploration than previous models, especially at higher `effort`. That often improves final results, but it can mean unprompted context gathering, multiple research threads, inflated thinking tokens and slower responses. If you don't want that, lower `effort` or constrain its reasoning with a prompt:

```text
When you're deciding how to approach a problem, choose an approach and commit to it.
Avoid revisiting decisions unless you encounter new information that directly
contradicts your reasoning. If you're weighing two approaches, pick one and see it
through. You can always course-correct later if the chosen approach fails.
```